What looks like a missing route in Anthropic's Compliance API may really be a missing credential. Omit the key, or send an unaccepted type like an `sk-ant-api03-...` Developer API key, and even `GET /v1/compliance/activities`, which has no resource ID in its path, replies as though the URL were wrong. Two endpoints differ and return 401 `authentication_error` for such requests: organization settings and Security posture. Everywhere else the reply is HTTP 404 with type `not_found_error` and the bare message `Not found`.